**Q: I typed an API key into the configuration window of Claude Desktop on third-party (3P). I assume it's now sitting in plain text somewhere?**

That depends on the device. Configuration that you author locally in the in-app configuration window goes to the `configLibrary/` folder of the application-data directory (`~/Library/Application Support/Claude-3p/` on macOS, for example). API keys in those files are encrypted where the app can use the device's secure storage, so the encryption is conditional on that storage being usable. The rest of the locally applied configuration isn't encrypted by the app.

Keep in mind that the files in `configLibrary/` aren't always the configuration in effect. A managed profile can replace the locally authored configuration.